Claude Sonnet 3.5 is an Anthropic model that became available on June 20, 2024. Its launch covered three platforms: the Claude API, Amazon Bedrock, and Vertex AI. All three are part of the same June 20 release, in which Anthropic described the model as its most intelligent to that point.